**Q: Can I save myself a tab and put one on-hand total per part on the `parts` sheet of the claude-for-manufacturing consolidated dataset?**

A single total on `parts` does not meet the contract. Stock belongs on the `inventory` tab, which has one row per part per location, joins on part, and records on-hand qty along with the location. The stated reason is that containment needs the location. If a part is held in three places, the `inventory` tab carries three rows for it, and someone containing suspect material can see where each quantity sits. One number on the part record would give the amount and lose the places.